**Why an unreachable ledger halts payroll planning**

Everything in a payroll plan rests on the cash forecast, so a run with no reachable ledger stops, and Claude says which category of connector is missing. The ledgers in question are MYOB, NetSuite, QuickBooks, Xero and Zoho Books, whichever the owner uses. Other outages are handled more lightly: when Gmail, M365 or a payment connector fails, it is named and the rest of the steps continue. Anthropic wrote these failure rules into plan-payroll, the Small Business plugin skill that checks cash, chases overdue invoices and stages payroll.